Oluwaseun is setting up Claude Code for a coding bootcamp and wants students to work with no plugins from any catalog. He shut the catalogs off, yet a few plugins still appear in students' terminals.

His first step was right. An empty `strictKnownMarketplaces` allowlist in managed settings locks out every marketplace source, including the official marketplace. The leftovers are plugins synced from claude.ai, which Claude Code downloads from each user's account rather than from a marketplace, so the lockdown doesn't cover them.

He can turn off the **Plugins and skills** setting on claude.ai for his organization. To keep that setting on and stop synced plugins in terminal sessions, he sets `syncClaudeAiPlugins` to `false`, which requires Claude Code v2.1.273 or later:

```json
{
  "strictKnownMarketplaces": [],
  "syncClaudeAiPlugins": false
}
```